A consultant works with two groups on the same supply chain modeling platform, one designing a warehouse network and one planning truck routes. She asks whether, once the platform is connected to Claude, there is a way to see those groups and change between them.

The Optilogic integration for Claude, listed in the Claude Marketplace, includes four account and team tools:

```
get_account
list_teams
list_team_members
switch_team
```

One is named for the account and three for teams. Going by the names, `list_teams` and `switch_team` are the two that match her question, and `list_team_members` concerns who is on a team. These tools sit alongside the integration's agent, artifact, file, folder and database tools. She needs a free or paid Optilogic account and is redirected to Optilogic to sign in and authorize access.